"Where did the models switch?" and "Did a fallback model run?" are separate questions for a Claude API request sent with the beta `fallbacks` parameter, and each has its own place in the response. For the first, look through `response.content`: every model that ran and declined this turn leaves one `fallback` block. For the second, content is not enough, because a sticky turn has no such block. The served-by signal that includes sticky turns is an entry of type `fallback_message` in `response.usage.iterations`.